**The follow-up request can't see yesterday's output file**

Claude wrote `/tmp/cleaned.csv` with the code execution tool in one Claude API call, and a later call finds nothing at that path. The cause is that the later call carried no container ID, so it ran in a new sandbox. Files persist only inside the container that holds them. The fix is to keep the ID from the earlier response's `container` object and supply it through the `container` request parameter, shown here with the Python SDK, where `response1` is the earlier response:

```python
response2 = client.messages.create(
    container=response1.container.id,
    model="claude-opus-5-6",
    max_tokens=4096,
    messages=[{"role": "user", "content": "Count the rows in /tmp/cleaned.csv"}],
    tools=[{"type": "code_execution_20250825", "name": "code_execution"}],
)
```